A contract backend engineer named Tomasz has been asked to estimate a payments integration by Friday. Before he can quote the work, he needs to know which calls exist, what each one expects and what it sends back, and he would like his AI agent to look this up for him.

Mastercard Developers, a plugin in the Claude marketplace, is described for this job. According to its listing, the server gives AI agents live access to Mastercard's full API catalog. The listing says this includes endpoint specs, request and response details, and structured documentation with code samples.

Those items match Tomasz's questions: endpoint specs for the calls, request and response details for what goes in and comes out, and code samples to read. Among the plugin's tools are `get-api-operation-list` and `get-api-operation-details`.